On Team or Enterprise, Claude Code must be at v2.1.326 or later before its built-in charts mod is available; otherwise the minimum is v2.1.321. A Team user running v2.1.321 is therefore still below the required version. The mod, a plugin that ships inside Claude Code, gives Claude a chart-drawing tool, and it additionally depends on a claude.ai subscription and on macOS or Linux outside WSL. Its name in `/plugin` is `cc-plugin-easel`, which you search for on the **Installed** tab before v2.1.333 and on the **Built-in** tab from that version on.